**Q: Halfway through a long batch in Binder Gauntlet, accelerated ESMFold2 quit with "illegal memory access". Is this known, and what did I lose?**

It has been seen before. The guide for Binder Gauntlet, the binder-design skill in anthropics/life-sciences, reports that the accelerated ESMFold2 build in `fast` mode has stopped part-way through long input lists with a CUDA error, either "illegal memory access" or "unspecified launch failure". The cause is not documented; it has appeared in long-running `fast`-mode processes. The failure is loud: the process exits, and the inputs it had not finished have no output.

Re-run the inputs that were lost. To avoid a repeat, fold fewer inputs per process, or set this variable, which is slower:

```bash
EF2_GRAPH_CAPTURE=0
```